**Sign-in method for Claude custom connectors**

Sign-in method is a setting shown while adding a custom connector, Claude's link to a remote MCP (Model Context Protocol) server, on a Pro or Max plan. It has three options: "OAuth," "API key," and "No sign-in." Claude detects one of them after the server URL is entered. The detected option should be checked, and changed if the server needs something different, before you click "Add."